**`/resume` in agent view says "running in a background agent". Now what?**

*Claude Code, agent view. Ran `/resume`, got that message. Is the conversation broken?*

The message tells you where the conversation is: a background session is already running it. When Claude Code shows `running in a background agent` after you run `/resume` in agent view, there are two ways forward.

The first is to use that background session and carry on working there. The second is to stop the background session and then try `/resume` again. Choose the first if you are happy to continue in the session that already has the conversation, and the second if you want to resume it yourself with `/resume`.